A junior programmer finds two lines in the code she is translating that can never run. Her team's guidelines say not to delete anything, and she asks whether that rule makes sense here.

Anthropic's code-migration-kit-with-claude-code repository holds a ruling on a matching case in its run1-toml difference report. In toml 0.10.2's `encoder.py`, lines 90-91 strip a `u` prefix. Translation A ported them with an "unreachable, ported 1:1" comment, because rulebook section S0 forbids deletion. Translation B, the scratch baseline, removed them.

The report ruled "both defensible". It found the code provably dead under both implementations, noting that A's `_repr` never emits a `u` prefix. Keeping it buys only line alignment for diff debugging, and deleting it changes nothing. The report judged S0's blanket ban on deletion to be doing low-value work in that case.